A Claude Enterprise organization that groups the Claude API's beta cost report by workspace sees null, because its default workspace is its only one and is reported without an ID. For a Claude Platform organization, even the default workspace comes back as a tagged ID in `group.workspace_id`. Attribution to a user profile works similarly: usage that named a profile shows a `uprof_` ID in `group.user_profile_id`, and usage that named none shows null. Neither field on `/v1/organizations/analytics/cost` is filled unless `workspace_id` or `user_profile_id`, respectively, is listed in `group_by[]`.